# Worked example: interpreting a Plugin installation setting

An administrator at a Claude Enterprise organization wants to know who an organization-owned Plugin is for. The Claude API's Plugins API answers this; it is not available to Claude Platform (Claude Console) organizations or to those with HIPAA readiness enabled. With the Plugin's ID in `PLUGIN_ID`, she runs:

```bash
curl https://api.anthropic.com/v1/organizations/plugins/$PLUGIN_ID/installation_settings \
    -H 'anthropic-version: 2026-10-21' \
    -H "Authorization: Bearer $ANTHROPIC_API_KEY"
```

The `data` array of the response includes this object:

```json
{
  "created_at": "2026-03-14T09:26:53.589793Z",
  "installation_preference": "auto_install",
  "plugin_id": "plugin_01JyHfbRkZvD1gW7oTqXc3Ne",
  "target": {
    "type": "organization"
  },
  "type": "plugin_installation_setting",
  "updated_at": "2026-03-14T09:26:53.589793Z"
}
```

She starts with `target`. Its type is `organization`, which means every member of the organization, so this is the Plugin's organization-wide setting. Had the entry belonged to a single RBAC Group, the target's `type` would be `rbac_group` and an `rbac_group_id` field would name the group.

Next is `installation_preference`, the setting that this target holds for the Plugin. It reads `auto_install`, one of four named values along with `required`, `available` and `not_available`. A value the API does not yet name would come back as stored.

The two timestamps answer different questions. `created_at` shows when the target first received a setting for this Plugin, and `updated_at` shows when that setting last changed. In this object both hold the same moment on 14 March 2026.

The remaining fields identify the record. `plugin_id` names the Plugin, and `type` is `plugin_installation_setting` on every object that this endpoint returns.